**Does a worktree hook in Claude Code run after git has made the worktree?**

I planned to use `WorktreeCreate` as a follow-up step once the normal git setup is done.

**Answer:** That plan won't work as described, because `WorktreeCreate` replaces the default git behavior. It is not an addition on top of it. The hook event fires while a worktree is being created in any of three ways:

- through `--worktree`
- through `isolation: "worktree"`
- for a background session

The matching cleanup event is `WorktreeRemove`, and its trigger carries a condition. Claude Code fires it when the worktree being removed is one that a `WorktreeCreate` hook created, so think of the two events as a pair.